Accepted is the status given to a Model Context Protocol (MCP) Specification Enhancement Proposal (SEP) that has been accepted while its reference implementation is still outstanding. A SEP sets out a concise technical specification and rationale for a major change to MCP. Acceptance alone does not make it Final, because Final requires the reference implementation to be complete. SEP-3398, Release Cycle Updates, a Process SEP created on 2026-09-17, is listed as Accepted.